The CopilotKit finance assistant quickstart in anthropics/claude-quickstarts maps each chat thread to one Claude Managed Agents session, which is why the agent remembers the conversation. For every session the server logs a Console trace URL where the raw agent activity can be watched. The thread-to-session map is held in memory, so any restart or serverless cold start begins fresh sessions. The README's verdict on this is "Fine for a demo, not for production."